An engineer writing a code-migration agent wants a settings dropdown that offers each current Claude Fable version, and she needs the exact strings to send to the Claude API. Three Fable models are current, each referenced by its alias, the short model identifier: `claude-fable-5-2` for Claude Fable 5.2, `claude-fable-5-1` for Claude Fable 5.1 and `claude-fable-5` for Claude Fable 5.

All three are Active. Each has a 1M-token context window and a maximum output of 128K tokens, so her agent's size checks on repository input and generated output can stay the same whichever of the three is selected. The Models API returns the live limits, shown here with a Python SDK `client`:

```python
for alias in ["claude-fable-5-2", "claude-fable-5-1", "claude-fable-5"]:
    m = client.models.retrieve(alias)
    print(m.display_name, m.max_input_tokens, m.max_tokens)
```

`max_input_tokens` is the context window and `max_tokens` is the output ceiling.